**PDF input costs on the Claude API**

PDFs sent to the Claude API are tokenized by pixel area, like images, at roughly one token per 28×28 patch. Rasterizing every page into context therefore means paying for all of them, whether or not the task uses them. To lower the input cost, upload the file and let Claude extract just the pages or passages it needs. This is the treatment that also works for large CSV files, which can be uploaded through the Files API and queried with the code execution tool.